`settings-hipaa.json` and `managed-mcp-hipaa.json` are a pair of example Claude Code files in the `examples/settings` folder of the anthropics/claude-code repository, meant for an organization that has the HIPAA configuration applied. They form a fuller `managed-settings.json` and `managed-mcp.json` pair with sandboxing, a network allowlist, credential protections and local data retention. A companion document, `README-hipaa.md`, explains each choice and what to edit before deploying.